**Postmortem (illustrative): the cheaper Claude model that barely moved the invoice**

*What happened.* A team moved its agent to a Claude model with lower token prices and projected savings from the rate card. The invoice fell far less than projected.

*Contributing factor 1: failures were left out of the forecast.* A cheaper model's real bill is set by the tasks it gets wrong. Each failed task bills its own tokens, then the tokens of the retry, then whatever the failure costs downstream.

*Contributing factor 2: the test set was typical tickets.* The team sampled near the median, but spend concentrates in a few hard tasks even when nothing fails. In a 20-problem WideSearch run that Anthropic measured, two problems accounted for 43% of the spend, while the cheapest ten accounted for 10%.

*Contributing factor 3: token prices were treated as task prices.* Claude Opus 5.5 charges twice what Claude Sonnet 5.5 does on every token type, cache reads included. Yet on Anthropic's SWE-bench Pro subset (not comparable to the public leaderboard), Opus 5.5 at `low` effort solved 87.4% for $0.12 USD per solved task, and Sonnet 5.5 at its default `high` solved 87.6% for $0.11 USD. The cost gap was about 7%, and the solve rates were inside run-to-run noise.

*Action items.*

1. Re-price each candidate in cost per completed task on the team's own traffic, counting failed attempts.
2. Add a stronger model at lower effort (a per-request setting that trades cost against intelligence) to the list, since it may finish with less work and offset much of its per-token premium.
3. Run the comparison on the hardest tenth of tasks.
4. Evaluate a multimodel strategy, which spends frontier intelligence on those hard tasks without paying frontier rates for everything else.